**The statement with Sid `AllowAnthropicCMEKDecryptExistingData`**

This Sid names a statement to add when you replace the policy on an AWS KMS key that already protects data as an Anthropic customer-managed encryption key (CMEK). It allows `kms:Decrypt` for Anthropic's role, so existing data can still be decrypted.

```json
{
  "Sid": "AllowAnthropicCMEKDecryptExistingData",
  "Effect": "Allow",
  "Principal": {
    "AWS": "arn:aws:iam::915198916910:role/anthropic-cmek-client-us"
  },
  "Action": "kms:Decrypt",
  "Resource": "*",
  "Condition": {
    "StringEquals": {
      "kms:EncryptionContext:anthropic:compartment_uuid": ["<COMPARTMENT_UUID>"]
    }
  }
}
```

Fill the condition with the compartment ID of every workspace the key is attached to now or was attached to before.